A dashboard that separates Excel activity from Word, PowerPoint or Outlook activity in Office agent telemetry needs a field found on all spans reaching your custom OpenTelemetry collector. Excel spans are marked `sheet`, Word spans `doc`, PowerPoint spans `slide` and Outlook spans `mail`, all in the label `agent.surface`. The platform that generated the span is recorded as `m` (Microsoft) in a second label, `agent.vendor`. Use this pair as your main filtering and dashboard dimensions.